A solo advisor has taken on a client with no assigned model portfolio. Her firm has access to many models, and she would prefer not to read through all of them. She asks Claude where to start.

The portfolio-rebalance-review skill in Anthropic's Claude for Financial Advisors plugin tells Claude not to recite the lineup that BlackRock Advisor Center returns in bulk, since that reads as "I have to evaluate all of these to pick a benchmark." Claude is to offer a short shortlist bracketing the household's actual asset-class split and name what each model is for.

The pick stays with her. Claude is told never to select a model or risk profile and never to fall back to stock risk-based sleeves. Until she picks, the mapping is left out and the rest of the review continues. BlackRock-sourced model or fund suggestions appear as options Advisor Center is offering, not as Claude's recommendation.